**Replacing a cron job on an old laptop**

Fatima's online shop gets its weekday order report from a laptop under her desk that starts an agent on a timer. Whenever the laptop sleeps, no report arrives.

A Claude Managed Agents deployment (beta) can carry the timer itself. The `schedule` field holds a recurring cron schedule with `type: "cron"`, a 5-field POSIX `expression` and an IANA `timezone` such as "America/Los_Angeles" or "UTC". Its presence enables scheduled execution, while null means the deployment is manual-only. The object returned by `POST /v1/deployments` adds the computed timestamps `last_run_at` and `upcoming_runs_at` to the schedule.

```bash
curl https://api.anthropic.com/v1/deployments \
    -H 'Content-Type: application/json' \
    -H 'anthropic-version: 2026-10-21' \
    -H 'anthropic-beta: managed-agents-2026-04-01' \
    -H "Authorization: Bearer $ANTHROPIC_API_KEY" \
    -d '{
          "agent": {"id": "agent_011CZkYpogX7uDKUyvBTophP", "type": "agent"},
          "environment_id": "env_011CZkZ9X2dpNyB7HsEFoRfW",
          "initial_events": [{"type": "user.message", "content": [{"type": "text", "text": "Compile the order report."}]}],
          "name": "Daily order report",
          "schedule": {"expression": "0 9 * * 1-5", "timezone": "America/Los_Angeles", "type": "cron"}
        }'
```